The 409 body from Delete project quotes the project ID inside `error.message`. The Compliance API (Claude Enterprise only) sends it when the target is a classic claude.ai project, the kind that bundles chats, and chats are still attached:

```json
{
  "error": {
    "type": "invalid_request_error",
    "message": "The \"claude_proj_01KGp4eZNug9ri4kE35RSppq\" project cannot be deleted as it has chats attached to it. Delete or detach all chats, and try deleting the project again."
  }
}
```

The error `type` is `invalid_request_error`, and the message states the remedy.